# Design note: traffic on a gateway's usage route from Claude Desktop

An LLM gateway that reports limits to Claude Desktop receives `GET /api/oauth/usage` calls under its base URL. This note covers when those calls come and what the handler does with them.

## When requests arrive

| Trigger | Frequency |
| --- | --- |
| Claude Desktop starts | One request |
| The user returns to the app | One request |
| A limit resets | One request afterward |
| Claude replies, user at 75% or more of a limit | At most once a minute |
| Claude replies, user below that share | At most once every five minutes |
| The user opens **Settings > Usage** | Immediately, then every five minutes while the page is open in the active window |

A user close to a limit can therefore generate more frequent calls during a conversation than a user with plenty of room left.

## Who is asking

Each call carries the user's credential in the form `Authorization: Bearer`. Configured headers are included only by Claude Desktop 19.56994.0 and later, so a handler that depends on such a header should account for earlier versions. Users on a static API key or the `x-api-key` auth scheme produce no traffic on this route, since the app doesn't request their limits.

## Where the answer comes from

The route ends at the gateway. Forwarding it to a model provider is the wrong design, because what the provider returns isn't about the user who asked.

## Reset times

Every entry in the `limits` list should include `resets_at` as an ISO 8601 time, such as `2027-01-11T00:00:00Z`, that lies in the future. Otherwise the limit still appears under **Settings > Usage**, but the user receives no notice above the message box on approaching it.